**Q: I have a SessionStart hook in `~/.claude/settings.json`, and I figured it follows my account into Claude Code cloud sessions. It never fires there. Where is this supposed to be configured?**

Hooks in your user-level `~/.claude/settings.json` stay on your machine, so a cloud session doesn't run them. SessionStart hooks, which run after Claude Code launches, are configured in a settings file, and the repository's `.claude/settings.json` is one such file. In an Anthropic-hosted environment, a session with several repositories doesn't load hooks from any repository's file.

Setup scripts, which provision the cloud VM before Claude Code launches, are configured elsewhere. Use the environment dialog at claude.ai/code, or the **Cloud environments** admin page for shared environments.